**Coding a Markdown-rewriting prompt in Python**

Suppose a Python MCP server should hand clients instructions for rewriting a chosen document in Markdown. The code takes a document id, builds the instruction text around it with an f-string, and returns a list holding a single user message. A decorator then gives it a name and description. The result is the prompt "format", implemented by `format_document`:

```python
from mcp.server.fastmcp.prompts import base

@mcp.prompt(
    name="format",
    description="Rewrites the contents of the document in Markdown format."
)
def format_document(
    doc_id: str = Field(description="Id of the document to format")
) -> list[base.Message]:
    prompt = f"""
The id of the document you need to reformat is:

{doc_id}

Add in headers, bullet points, tables, etc as necessary.
"""
    return [base.UserMessage(prompt)]
```